**How to Start Building in the Claude App's Artifacts Space**

Claude artifacts are shareable apps, tools and games that a person makes by telling Claude an idea. No coding is required. These steps follow Anthropic's announcement of June 25, 2025, which introduced the artifacts space.

1. **Open the space.** Find it in the sidebar of the Claude app. In the June 25, 2025 announcement, Anthropic listed Free, Pro, Max and Ultra users as having access.

2. **Choose a starting point.** You can browse curated artifacts for inspiration, customize an existing creation in minutes, or build from scratch through simple conversation.

3. **Describe the idea.** Tell Claude what you want the app to be. Anthropic suggested three examples: a personalized storytelling app, a coding tutor that adjusts to different learning styles, and a creative writing assistant.

4. **Keep your work together.** The space also lets you organize everything in one place.

5. **Share the result.** A shared artifact can be viewed by anyone. For the full experience, a viewer signs in to a Claude account, and an account on any plan will do.

Steps 1 and 5 concern different kinds of access. The plan list in step 1 describes who could use the artifacts space at the time of the announcement, while step 5 describes the people who view an artifact that has been shared.